**`dpkg-deb -f` identifies the offline Claude Desktop package**

`dpkg-deb -f` prints the version and architecture of the offline Linux `.deb` of Claude Desktop on third-party (3P). Run it after the `gpg` signature check, because the signature doesn't tell you which package the file is:

```bash
dpkg-deb -f claude-desktop-offline.deb Version Architecture
```

Check that the version is the one you expect and that it ends in `+offline`. The architecture must be `amd64` for x64 devices or `arm64` for Arm devices.